A data engineer's loader replaces every missing cost with zero. His 2026 chart now shows Office skills costing nothing until mid-June and then jumping, which the budget owner reads as a sudden spike.

The Claude API's Get Skill Usage endpoint (`GET /v1/organizations/analytics/skills`, beta, Claude Enterprise plan, `read:analytics` scope) treats null and "0" differently. Both `estimated_overage_spend` and `attributed_list_price` are null when spend reporting is not enabled for the organization. Both are also null on `office_agent` product cuts dated before 2026-06-18, the start of Office Agent attribution data.

A value of "0" is an actual result. In `estimated_overage_spend`, it means no overage spend was attributed to the skill. In `attributed_list_price`, it means attributable usage existed but none was attributed to this skill. The loader should keep nulls as nulls, and the chart should show the Office period before 2026-06-18 as having no data.